Mintlify's automated documentation maintenance agent is a Claude-based agentic system that monitors code repositories. When it detects drift between code and docs, it automatically generates a pull request. One example of drift is an API endpoint that has changed while the documentation still references the old version. According to Anthropic's case study, one Mintlify enterprise customer reported 43 outdated code examples identified and fixed in the first month alone.